**Which library versions does the `/build-dashboard` base template load, and what's the page skeleton?**

The base HTML template of the `/build-dashboard` skill (Data Analyst plugin, anthropics/knowledge-work-plugins) loads `chart.js@4.5.1` and `chartjs-adapter-date-fns@3.0.0` from cdn.jsdelivr.net. Each script tag carries a sha384 `integrity` hash and `crossorigin="anonymous"`:

```html
<script src="https://cdn.jsdelivr.net/npm/chart.js@4.5.1" integrity="sha384-jb8JQMbMoBUzgWatfe6COACi2ljcDdZQ2OxczGA3bGNeWe+6DChMTBJemed7ZnvJ" crossorigin="anonymous"></script>
<script src="https://cdn.jsdelivr.net/npm/chartjs-adapter-date-fns@3.0.0" integrity="sha384-cVMg8E3QFwTvGCDuK+ET4PD341jF3W8nO1auiXfuZNQkzbUUiBGLsIQUE+b1mxws" crossorigin="anonymous"></script>
```

The body is a `div` with the class `dashboard-container`. Inside it come a header holding the title and filters, then three sections with the classes `kpi-row`, `chart-row` and `table-section`, and last a footer that shows "Data as of:" followed by a span with the id `data-date`.